**Decision guide: which tool manages which Claude Platform job?**

Claude Platform resources can be reached through the `ant` CLI, through Terraform and through language SDKs. The right choice follows from what the developer is trying to do.

*You want agents, environments, skills, memory stores, vaults or deployments stored as files under version control.* Use `ant apply`, a command of the Anthropic CLI (`ant`). It is the recommended route for those six resource kinds.

*Your infrastructure is already described in Terraform.* Claude Platform resources can be managed under Terraform too, and resources that already exist can be imported. The credentials required are specified per kind of resource, so check what each kind needs before planning a setup around one credential.

*You want to watch a Managed Agents session and approve its tool calls by hand.* Run `ant beta:sessions connect`. It opens an interactive viewer for the session, with keybindings and a prompt for allowing or denying tool calls. Adding `--web` gives a local viewer instead, which comes with its own rules about its URL and lifetime.

*You want application code to work with agents and sessions.* Use an Anthropic SDK. The SDKs include beta support for Managed Agents, covering `/v1/agents`, `/v1/sessions`, `/v1/environments` and related resources.

Authentication is a separate decision with three options on Claude Platform: API keys, interactive OAuth login, and Workload Identity Federation, usually shortened to WIF.